**What back-end systems do Curative's agents run on? An off-the-shelf claims platform?**

No, the systems are bespoke. Anthropic's November 10, 2026 article says all of the health insurer's agents sit on claims, prior authorization and finance systems that 13 engineers rebuilt in 2026 with Claude Code. The team had once sized building a claims system alone at 100 engineer-years.

CEO Fred Turner said Curative is not trying to plug its agents into a claim system. In his words: "The claim system is Python running in AWS, and it has an MCP and it has an API, and Claude wrote it, so it understands it."